**Building a cost estimate for Claude Managed Agents on Amazon Bedrock. Is there model traffic beyond the agent's own turns that I should count?**

There can be, if your toolsets use the `auto` permission policy. Under `auto`, Claude Managed Agents on Amazon Bedrock (beta) can send extra model requests in order to evaluate a tool call. This may apply even if you never chose the policy: `auto` is what the agent toolset and MCP toolsets get by default, where it's available, when their `default_config` sets no policy.

AWS operates and bills Claude Managed Agents on Amazon Bedrock. To see how those evaluation requests are charged, read the Charges section of AWS's guide to Claude Managed Agents.